# Worked example: two overlapping MCP release cycles

This example follows three Maintainers of the Model Context Protocol (MCP) project through a handover. Ana is primary release manager for Release A, and Ben is secondary.

**During the cycle for Release A.** Ana coordinates the calendar, schedules reviews of Specification Enhancement Proposals (SEPs), manages the soft and hard freezes, tracks SDK readiness, and handles publication and communications. Ben helps keep the SEP review queue and the handoff notes up to date while getting ready to lead Release B, because a secondary always steps into the primary seat for the next release.

**Before planning for Release B begins.** Core Maintainers select a new secondary release manager, Chen.

**The two-month overlap.** MCP release cycles overlap by two months. For that period Ben holds two roles: secondary on Release A and primary on Release B, whose planning he leads together with Chen. Ana, the outgoing primary, stays accountable for Release A until it is published.

**Release day.** The release managers complete the handoff notes, recording each outstanding issue and the person who owns it.

**After the release.** The release managers publish a retrospective on five topics:

- how long items waited in the SEP review queue
- how ready the release was at soft freeze
- whether SDK betas were available
- which critical fixes landed after hard freeze
- how heavy the release manager workload was while cycles overlapped

If Release A were the project's first release, Ana would not have needed a prior turn as secondary to serve as its primary release manager.